Keeping a model's earlier thinking takes two steps when a self-hosted Claude Managed Agents server sends calls to a model gateway whose `inference.gateway.format` is `anthropic-messages`. Begin at the gateway and confirm that both `anthropic-beta` (a header) and `thinking.block_binding` (a request field) get passed along. Turns can fail when either is dropped. Only after that check should you set `inference.thinking_binding` to `true` in the server's settings.